# Gross, Net and Derived Metrics in the ShopCo Example

The `data-context-extractor` skill, part of the `data` plugin in Anthropic's anthropics/knowledge-work-plugins repository, includes an example generated skill for a fictional retailer named ShopCo. Its glossary defines five terms, compared here.

| Term | Full name | ShopCo definition | Note |
|---|---|---|---|
| GMV | Gross Merchandise Value | Total order value before returns and discounts | For top-line reporting |
| NMV | Net Merchandise Value | GMV minus returns and discounts | For actual revenue |
| AOV | Average Order Value | NMV / order count | $0 orders excluded |
| LTV | Lifetime Value | Total NMV per customer since first order | Rolling calculation, updated daily |
| CAC | Customer Acquisition Cost | Marketing spend / new customers | By cohort month |

AOV and LTV are both built on NMV rather than GMV, while CAC uses neither.

Under Key Metrics, the example documents two metrics in more depth. Each entry carries a definition, a SQL formula, a Source field naming where the data lives, and caveats. Only the GMV entry adds a time grain.

| | GMV | Net Revenue |
|---|---|---|
| Definition | Total value of all orders placed | Actual revenue after returns and discounts |
| Formula | `SUM(order_total_gross)` | `SUM(order_total_gross - return_amount - discount_amount)` |
| Source | `CORE.FCT_ORDERS.order_total_gross` | `CORE.FCT_ORDERS` |
| Time grain | Daily, aggregated to weekly/monthly | Not given |

The caveats differ. GMV counts orders that may later be cancelled or returned. Net revenue shifts when returns arrive after the order; in the fictional ShopCo data they can come up to 90 days later, and the example says to use `settled_revenue` for finalized numbers.